# Troubleshooting: one turn in a long Claude API conversation takes far longer than the rest

**Symptom.** Most turns answer in a few seconds, but a single turn late in the conversation stalls.

**Likely cause.** The requests enable threshold compaction, the Claude API beta that summarizes earlier turns once the prompt reaches a token count. Look for `betas=["compact-2026-01-12"]` together with this setting:

```python
context_management = {"edits": [{
    "type": "compact_20260112",
    "trigger": {"type": "input_tokens", "value": 50000},
}]}
```

Whichever request crosses the trigger has to write the summary first and answer second, and the user waits through both. The value 50,000 is already the lowest threshold that the API accepts.

**How to confirm.** A request that compacts before answering makes two passes, and `usage.iterations` on the response lists the token usage of each. This Python line collects the passes from a response `m` and falls back to plain usage when there is no list:

```python
passes = getattr(m.usage, "iterations", None) or [m.usage]
```

Inspect `passes` for the slow turn to see the compaction pass alongside the answer.

**How large the stall can be.** In a Claude Cookbook demo (November 2, 2026) with ten claims of about 8K tokens each in one conversation, compacting at 50K tokens held one turn for 21.4 seconds. Without any compaction the slowest turn took 5.4 seconds.

**Fix.** Move to compaction on demand and send the summary request in the background. This mode has a different beta, `compact-2026-09-04`, so change the `betas` value along with the logic. The same demo measured a longest wait of 4.9 seconds this way.